Handling protected health information (PHI) with Claude on a cloud platform depends on which offering is in use. On Claude in Microsoft Foundry, the condition is meeting the requirements set for Microsoft Foundry. On Claude Models on Google Cloud (Anthropic managed) or Claude Platform on AWS, a feature must be both eligible and supported by that platform. The partner-operated platforms, Amazon Bedrock and Claude Models on Google Cloud (Google managed), are not covered and have their own compliance documentation. These terms define the cloud scope of Anthropic's HIPAA readiness arrangement.